**Q: Do the MCP SDKs have to implement my SEP before it counts as Final? And is Final enough to get it into the next spec release?**

SDK implementations are not required for Final status. A SEP (a Model Context Protocol proposal) reaches Final when its sponsor has verified all required artifacts, including the specification changes, the reference implementation, and any required conformance tests.

Final alone does not put the SEP in a release. Two things must both be true by the soft freeze date: the SEP has reached Final, and its pull request has been merged. Soft freeze is the milestone 2.5 months before an MCP specification release, when review closes and the release scope is fixed.